During a routine check, the developer behind an architecture firm's drawing-search tool finds a trusted certificate that no teammate recognizes. His instinct is to have it removed and move on.

His tool runs through a Claude Enterprise MCP tunnel, and the entry is a certificate authority (CA) that Anthropic trusts when verifying the firm's proxy. For a CA that nobody can account for, he works with an Owner and follows the procedure named Revoke an unused certificate. That procedure first rules out an innocent explanation: an old CA that an install still serves.

If the CA remains unexplained after that check, revoking it does not end the matter. The firm also responds to the tunnel as compromised, even if the Owner has already revoked the CA. An attacker with a connect token and a setup token can add a CA and read requests, including OAuth tokens.